**Avoiding duplicate work after Claude Code stops following a task**

Rerunning a tool can do the same work twice if Claude Code quit tracking the first run without learning how it ended. The safe order is to ask the MCP (Model Context Protocol) server what happened first, perhaps by having Claude query it through its other tools, and only then decide on another call. The sign that you're in this position is the transcript line for the MCP task, the server-side job behind the call, finishing with the words `outcome unknown.`